The Streamlit app in the Anthropic Computer Use Demo (the `computer-use-demo` project in anthropics/claude-quickstarts) is the interface for interacting with the demo's computer use agent loop. It is already configured with auto reloading, so a developer does not have to turn that on. The development setup pairs auto reloading with a `docker run` mount that places the repo's code inside the container, letting files be edited from the host:

```bash
-v $(pwd)/computer_use_demo:/home/computeruse/computer_use_demo/
```